**Q: Claude Code refused my git email as a client's identity. I sign in with an API key, and I thought the account email check didn't run in that setup. What changed?**

That came with Claude Code 2.1.334, released December 1, 2026, which extended the account email check in two ways. First, the check began refusing your git email as a client's identity too. Second, it started running when Claude Code is used with an API key, with Bedrock, or with Google Cloud's Agent Platform. So an API key setup is covered from that release on.

To stop the check, disable the Privacy plugin. If you aren't sure whether your install includes the change, print your version:

```
claude --version
```